A support ticket category can be described by a condition that a ticket must meet instead of by a collection of sample tickets. Applying such a definition calls for understanding the meaning of the text. Bag-of-words models and simple pattern matching are what traditional ML (machine learning) often uses, whereas a large language model can apply the rule itself. For condition-defined classes, the preferable classifier is Claude.